Sometimes the basic Claude Code Analytics dashboard in the Claude Console shows too little, while the OpenTelemetry integration is more complex than a team wants to take on. For that case Anthropic offers an Admin API endpoint, `/v1/organizations/usage_report/claude_code`, that goes deeper than the dashboard without OpenTelemetry's complexity. Its name is the Claude Code Analytics API.